**`401 Unauthorized` as the sign-in trigger**

`401 Unauthorized` with a `WWW-Authenticate` header is the only response that makes Claude start sign-in for a connector using lazy authentication, where OAuth is deferred until a protected tool is called. The HTTP request itself has to fail with that status. An MCP tool handler can't produce it: once the MCP SDK is running a tool, whatever the handler returns is wrapped in a `200`. The check therefore belongs in the server's HTTP handler, where it inspects the parsed JSON-RPC body before the request reaches the SDK.